**Worked example: one shared Claude API client for a Java batch job**

A nightly job summarizes build logs with the Anthropic Java SDK. It has two requirements: all traffic leaves through `proxy.example.com` on port 8080, and every response is checked against its expected types when it arrives.

The project depends on `anthropic-java`. That artifact has no logic itself. It depends on `anthropic-java-core` and `anthropic-java-client-okhttp` and exposes the APIs of both. The second of these depends on OkHttp and supplies `AnthropicOkHttpClient`, used below, along with `AnthropicOkHttpClientAsync`.

```java
import com.anthropic.client.AnthropicClient;
import com.anthropic.client.okhttp.AnthropicOkHttpClient;
import java.net.InetSocketAddress;
import java.net.Proxy;

AnthropicClient client = AnthropicOkHttpClient.builder()
    .fromEnv()
    .proxy(new Proxy(Proxy.Type.HTTP, new InetSocketAddress("proxy.example.com", 8080)))
    .responseValidation(true)
    .build();
```

The `proxy()` call receives a `java.net.Proxy` with the hostname and port. HTTPS requests travel over `Proxy.Type.HTTP` too, so no other type is needed. Should the proxy later demand a password, the builder also needs a `proxyAuthenticator()` call.

Placing `responseValidation(true)` on the client builder makes validation the default for all method calls. Had only one call needed it, the job could have passed `RequestOptions.builder().responseValidation(true).build()` as the second argument to `client.messages().create(...)`.

Three builder methods are left out on purpose: `sslSocketFactory()`, `trustManager()` and `hostnameVerifier()`. They exist for custom HTTPS/SSL configuration, but most applications should keep the system defaults, whose special optimizations can be lost when the implementations are modified.